**Background jobs in a repository that doesn't suit git worktrees**

For a repository in which git worktrees are impractical, Claude Code offers a way to let background jobs make their edits straight in the working copy, with no call to the `EnterWorktree` tool required first. Add this to a user, project, local, or managed settings file:

```json
{
  "worktree": {
    "bgIsolation": "none"
  }
}
```

The sub-key involved is `worktree.bgIsolation`, whose value is `"worktree"` when you leave it alone.